Each sourced background report from a documentary studio's fact-gathering assistant costs more than the producers like. It runs on a Claude Fable model, and the developer asks whether a middle setting would be the sensible compromise.

The setting is effort, which controls how much the model thinks, calls tools and verifies its work. Anthropic's rubric scores on DeepResearch Bench II:

| Effort | Claude Fable 5.2 | Claude Fable 5.1 |
| --- | --- | --- |
| `low` | 54.5% ($1.49 USD per task) | 60.5% |
| `medium` | 55.0% ($2.16 USD per task) | 60.5% |
| `high` | 57.7% ($4.82 USD per task) | 63.0% |

For Claude Fable 5.2, `medium` was not measurably above `low`, and Claude Fable 5.1 scored the same at both. The gain appeared at `high`, which is Claude Fable 5.2's default on the Messages API. Effort's effect on research tasks varies, so the developer measures the exact model the studio ships on its own topics.